A fintech developer has just finished connecting an internal ledger tool to Claude Enterprise. An Owner gave her a token so that the installer could register certificates automatically, and she is inclined to leave it active in case an upgrade needs it.

That token is the MCP tunnel's setup token, used by the **Setup token** certificate option, and it should be revoked as soon as setup passes. A running install doesn't need it. Leaving it active has a cost: until it is revoked or expires, whoever holds it can add or revoke a certificate authority (CA) on the tunnel.

Revocation happens in claude.ai and belongs to an Owner or Primary Owner. After deleting the token's stored Secret, she asks the Owner to open the tunnel's page and revoke the token under **Setup tokens**.